A drone-survey startup serves its map tools to Claude from one Kubernetes pod plus one separate machine. Its engineer is about to launch a parallel Kubernetes deployment with a different certificate setup and assumes that only that deployment's own pods matter for sizing.

The count is shared. When a Claude Enterprise MCP tunnel changes its certificate option, a second install runs next to the first, and all installs together may total at most three tunnel clients. Pods and hosts both count as clients. Past three, one of them can be refused.

On Helm, the value that controls this is `gateway.replicaCount`. The existing pod and host take two places, so the engineer chooses `1` for the second install and uses that count during its setup. Had three clients been running already, one install's count would be lowered, and the change applied, beforehand.